**Q: Moving existing Claude API code to Claude Opus 5.6 is just changing the model string, right?**

Don't assume so. Before you move existing code to Claude Opus 5.6, read Anthropic's migration guides for that model's breaking changes, meaning changes that can stop existing code from working. Do the same before moving to Claude Fable 5.2 or Claude Mythos 5.2, and look up the specific model you are targeting. A second check applies only to some organizations: if yours has a zero data retention (ZDR) arrangement, review the model's data retention requirements before you use it.